Building a resubmission list after a Claude batch run requires knowing which requests expired, as opposed to those that succeeded, errored or were canceled. Expired requests are the ones to send again. The Anthropic Go SDK gives each of the four Message Batches API outcomes its own type, and the code sorts them with a type switch over `result.Result.AsAny().(type)`.

```go
var resubmit []string
succeeded, errored, canceled := 0, 0, 0
for stream.Next() {
    result := stream.Current()
    switch result.Result.AsAny().(type) {
    case anthropic.MessageBatchSucceededResult:
        succeeded++
    case anthropic.MessageBatchErroredResult:
        errored++
    case anthropic.MessageBatchCanceledResult:
        canceled++
    case anthropic.MessageBatchExpiredResult:
        resubmit = append(resubmit, result.CustomID)
    }
}
if err := stream.Err(); err != nil {
    log.Fatal(err)
}
fmt.Println(succeeded, errored, canceled, resubmit)
```